**Q: I'm new to this plugin and looking at the top of the rebalance memo. What goes in the first part, and what is the "governing reference" line asking for?**

In Anthropic's Claude for Financial Advisors plugin, the Rebalance Rationale Memo opens with Client Objective & IPS Reference, where IPS is the client's investment policy statement. It records three things. First is the client's stated objective or risk profile; the template's example is "Moderate Growth, 70/30, ±5% bands". Second are two dates: the date of the IPS and the date of the last review. Third is the governing reference for the memo's figures. The template requires that reference to be named exactly as the drift analysis's Data Note labels it, so the wording is copied and not paraphrased.